Bringing Claude Code into an engineering environment that a team already has is a subject Anthropic addresses for semiconductor engineers, and the method it names is Model Context Protocol (MCP) servers. The same session looks at the state of Claude's capabilities for semiconductor use cases and at what the roadmap holds. Both subjects are listed under "What you'll learn" for the Anthropic webinar "Claude Code for Semiconductor Teams," which is offered on demand.